**Q: I added a custom plugin marketplace to Claude Desktop. Do I have to refresh it by hand forever? I also remember a refresh saying it had worked when nothing had changed.**

No. Claude Desktop v1.24012.0 (2026-07-21) added an option to keep custom plugin marketplaces up to date automatically.

Your memory of the refresh matches a bug that was fixed in the same release: a marketplace refresh could report success before the sync had run. Version 1.24012.0 also fixed a related problem in which re-adding a marketplace that already existed did not refresh its contents. All three changes were listed among the general changes to Claude Desktop for that release.